**Q: I've got a base system prompt for generating HTML with Claude and a separate block of design advice. How do I actually combine them in Python?**

Join the two strings with a blank line and send the result as the system prompt. The Claude Cookbook guide "Prompting for frontend aesthetics" (October 21, 2025) does it this way. `BASE_SYSTEM_PROMPT` sets the tech stack and output format, and `DISTILLED_AESTHETICS_PROMPT` is the `<frontend_aesthetics>` block on typography, color, motion and backgrounds. The notebook's helper, `generate_html_with_claude`, streams the reply from `claude-sonnet-5-5` with the Anthropic Python SDK, extracts the HTML, saves it and opens it.

```python
USER_PROMPT = "Create a SaaS landing page for a project management tool"

generate_html_with_claude(BASE_SYSTEM_PROMPT + "\n\n" + DISTILLED_AESTHETICS_PROMPT, USER_PROMPT)
```

The API call inside the helper is:

```python
with client.messages.stream(
    model="claude-sonnet-5-5",
    max_tokens=64000,
    system=system_prompt,
    messages=[{"role": "user", "content": user_prompt}],
) as stream:
    for text in stream.text_stream:
        full_response += text
```

In the guide's example run, the SaaS landing page took 98.2 seconds, was saved as `html_outputs/20251021_101010.html`, and opened in the browser.